**Q: On macOS I detect a Keychain save failure by checking for `authentication_failed` and a 401. After an upgrade of the Claude Agent SDK for TypeScript, my check never fires. What should it look for?**

Both values changed in version 0.3.329. When the macOS Keychain can't save a refreshed login, the error's two fields differ as follows:

| Field | Before 0.3.329 | From 0.3.329 |
|---|---|---|
| `error` | `authentication_failed` | `invalid_request` |
| `api_error_status` | 401 | `null` |

Update the check to expect `invalid_request` in `error` and `null` in `api_error_status`. The change applied to this one case, a refreshed login that the macOS Keychain could not save.